On Claude Platform, a 503 error carrying `storage_not_ready` can answer Messages API requests to a workspace whose change to customer-owned storage is still pending, and the response is to try again in a minute. The wait arises under Enterprise Frontier Safeguards (beta) when a workspace with no bucket starts using your Amazon S3 bucket. It usually ends within 10 minutes, though it can run longer. If 4 hours pass after the change with no new objects under `slab/` or `safeguards-data/slab/`, contact your Anthropic account team.